**Q: My phone says I have to update the Claude app before I can use voice mode, but it's a work phone and the company controls the apps. What now?**

Voice mode on mobile requires a recent version of Claude for iOS or Claude for Android. Normally the fix is to update the app and then try voice mode again. Since your organization manages your app, ask your IT team to update it for you.

Be aware that the message isn't always the same. In CarPlay, or on a very old version of the Claude app, you may see a different error.